**Getting a one-hour cache entry from C#**

*Our batch of Claude calls is spread out over most of an hour, and I've heard prompt caching has a longer-lived option. What do I set in the .NET SDK? Also, is there a type string to fill in?*

Set `Ttl` (time to live) on the `CacheControlEphemeral` object that serves as the cache marker. The property is optional, and its two values are `Ttl.Ttl1h` for one hour and `Ttl.Ttl5m` for five minutes. For your case:

```csharp
System = new List<TextBlockParam> {
    new() {
        Text = longSystemPrompt,
        CacheControl = new CacheControlEphemeral { Ttl = Ttl.Ttl1h },
    },
},
```

The target-typed short form is `new() { Ttl = Ttl.Ttl1h }`. As for the type string, leave it alone: `CacheControlEphemeral` in the Claude C# SDK assigns `"ephemeral"` to its own `Type`.